Priya, a technical writer, has spotted a confusing paragraph in an example notebook and wants to send a correction, but she is unsure what to call her branch or how to word her commit message. The Git workflow for Claude Cookbooks (anthropics/claude-cookbooks), set out in its CLAUDE.md, answers both.

Branches are named `<username>/<feature-description>`: her username, a slash, then a description of the change. Commit messages follow the conventional commits format, in which a type prefix comes first:

```
feat(scope): add new feature
fix(scope): fix bug
docs(scope): update documentation
style: lint/format
```

The `feat` form is for a new feature, `fix` for a bug fix, `docs` for a documentation update and `style` for lint or format changes. In these examples the first three carry a scope in parentheses and `style` has none. Priya's wording change fits the `docs(scope):` form.